Tomás set up Claude Code months ago to run a style checker after every file change. His team has since dropped that checker, and he wants it gone for good. It is a hook, a handler that runs automatically at a set point, and it is defined in a settings file like this:

```json
{
  "hooks": {
    "PostToolUse": [
      {
        "matcher": "Write|Edit",
        "hooks": [
          {
            "type": "command",
            "command": "${CLAUDE_PROJECT_DIR}/.claude/hooks/check-style.sh",
            "args": []
          }
        ]
      }
    ]
  }
}
```

To remove a hook defined in a settings file, Tomás deletes its entry from that file. The `/hooks` menu won't do it for him because it is read-only, though it does show the path of the settings file where the hook is defined. Once he saves the edit, Claude Code's file watcher normally picks up direct changes to hooks in settings files automatically.